When you audit what an automated workload may do on the Claude API, look at two things: which workspaces its identity belongs to, and which federation rules point at that identity. Those memberships and rules are where its abilities come from. The identity itself is called a service account, and on its own it holds no permissions. With the Anthropic Terraform provider, a bare `anthropic_service_account` block therefore only establishes who the workload is.